# Where to look for each Claude Tag cost question

Cost information for Claude Tag, the product that puts Claude in Slack channels, lives in four places. The right one depends on what you need to know.

| Question | Where to look |
| :- | :- |
| What has each channel spent, and how do I cap it? | Usage page, `claude.ai/admin-settings/usage/claude-tag` |
| What is each channel's list-price spend this month, counting usage a promotional credit covered? | **List price** column of the **Spend by channel** table at `claude.ai/analytics/claude-tag` |
| Which kind of work drives spend? | Category split at `claude.ai/analytics/claude-tag` |
| Which Slack users does channel spend trace to? | Analytics API, on a Claude Enterprise plan |
| What is the exact amount? | The invoice |

Choose the usage page when you intend to change something. The organization's spend limit, the per-channel limits and the per-channel breakdown all sit on it. Some organizations can't reach it: those billed through a reseller don't have the page, and an admin whose role can't view billing is among those redirected to personal usage settings.

The analytics page is the choice for understanding patterns. It splits channel spend into Engaged, Proactive, Scheduled and Monitoring. Each billed category shows its share of channel spend for the period you select, and Monitoring is marked as not billed. Treat the shares as estimates, and take any exact amount from the invoice.

Turn to the Analytics API when channel-level numbers are too coarse. It attributes Claude's channel work to individual Slack users, a view that claude.ai doesn't offer, and it is available for this purpose to organizations on a Claude Enterprise plan.